**A fix that changed a second thing**

Omar reviews changes on a ported reporting tool. One patch corrects a flagged rounding defect, but it also alters how a date prints. He wonders whether to approve it, since both results look better.

Under the post-parity burndown prompt in Anthropic's Claude Code Migration Kit, `prompts/06-post-parity.md`, the patch fails review. Every marker classified as "fix now" ships as its own flagged change, following the rule "one marker, one change". The markers are the `BUG(port)`, `TODO(port)` and `PERF(port)` notes for work that the port deferred.

Each change re-runs the parity referee and must prove that the only behavior that changed is the marked defect. The prompt says that "a fix that moves any other output is two changes, and a failed review." The date output moved, so Omar's patch counts as two changes and does not pass.